**The `computer-use-2024-10-22` beta in the Anthropic Python SDK**

`computer-use-2024-10-22` is the computer use beta that version 0.37.0 of the Anthropic Python SDK added on 2024-10-22, together with a new model. The same release added the messages beta to two platform clients of the SDK: the Bedrock client for Amazon Bedrock and the Vertex client for Google Vertex.